**Questions and answers: what Asana's agents hand to people**

These answers reflect Asana's practice as reported in Anthropic's article of September 29, 2026 on human-agent teams built with Claude. Asana calls its agents AI teammates.

*What does a seller get after asking a product question in Slack?*
An Asana app in the shared channel makes the question an Asana task, and an agent takes it. The seller receives a reply with source links if approved guidance exists.

*What reaches the product team?*
A question with no approved answer that also points to a product gap becomes a task in the product team's intake project, which the agent adds to the backlog.

*When does the enablement team hear from the agent?*
It gets a task to update training material and documentation when one question keeps returning and the agent keeps posting the same record in response. The arrangement frees that team for strategic, higher-priority work, and heavy questioning on a topic around a new product shows it where more training or information is needed.

*What do customer leaders receive?*
At-Risk Renewal, an AI teammate built by Asana's customer experience organization, produces a structured digest every day. It reads all at-risk renewal tasks across the global portfolio, covering the updates, status notes and comments of each customer success manager, and sorts its findings into positive momentum, negative momentum and recommended follow-ups.

*Do agents choose what engineers build?*
In Command by Asana, a product for managing large engineering teams, agents fill a team's unplanned board with tickets drawn from customer feedback and from comments in the team's Slack feedback channel. People decide which tickets move into the cycle. Command then gives optimistic, balanced and conservative estimates of time to completion, and each ticket can be assigned to a person or a coding agent.